**`<name> is already at the latest version (<version>).`**

This message comes from `claude plugin update` in Claude Code. It can appear even after the plugin's author has pushed new commits, and it means that the version Claude Code computes for the plugin hasn't changed. As a result, the plugin's files on disk stay as they are. A manifest that pins `"version"` is one cause. There is one thing the update can still do in that cached copy: when you start the update yourself, it can retry a dependency install that didn't finish.